Two internal tool servers sit behind a gym chain's member assistant: one for class timetables and one for equipment repairs. The developer has started sketching her own dispatcher to decrypt Claude's incoming calls and send each to the right machine.

With an MCP tunnel on Claude Platform, a research preview on the Claude API, that job belongs to the proxy. The proxy is Anthropic's routing component, one of two parts of the tunnel stack running in the gym's network (the other is Cloudflare's connector, cloudflared). It does three things:

1. It terminates inner TLS, the encryption layer running from Anthropic's back end to the proxy.
2. It validates that upstream IPs fall within an allowed range.
3. It routes each request by hostname to the correct upstream Model Context Protocol (MCP) server.

Timetable and repair calls separate because each server has its own hostname.